**The lean system prompt in Claude Code**

The lean system prompt became Claude Code's default with version 2.1.154, released May 28, 2026. The change applied to all models apart from a stated set of exceptions: Haiku, Sonnet, and Opus 4.7 and earlier. Opus 4.8, which shipped in that same version, fell outside the exceptions and therefore received the lean system prompt by default.